An IT administrator, Dmitri, controls which tool servers developers may connect to in Claude Code. He has just learned that a helper agent's file can declare servers of its own, and he worries that this is a way around his rules.

It isn't. Servers declared in a subagent's frontmatter, in the `mcpServers` field, fall under the MCP restrictions that govern the main session:

* the `--strict-mcp-config` and `--bare` flags
* enterprise managed MCP configuration
* the `allowedMcpServers` and `deniedMcpServers` policies

When any of these blocks a server, Claude Code skips it and shows a warning that names the blocked servers, so a developer can see why the subagent is missing tools. One exception is worth knowing: `--strict-mcp-config` doesn't filter servers passed inline through `--agents` or the SDK `agents` option. Dmitri's managed-settings restrictions still apply to every subagent, however it is defined.